"Guardrails that keep limits working" is the group of five practices that maintain the product-enforced limits of a non-promptable Claude offering:

1. Screen requests and replies, using a lightweight model.
2. Check for workarounds, meaning other ways to reach Claude that skip the limit.
3. Test the limit before launch and after changes to the model, the prompt or a feature.
4. Monitor the limit for replies that go past it.
5. Fix gaps in the limit, or treat the offering as promptable if a gap can't be fixed promptly.